Car dealerships on a listing-description generator have approved paying for their own Claude usage, yet the vendor is still paying for every request. The HTTP calls name each dealership and send nothing else about payment.

Naming the customer only counts usage against their user profile. To charge the customer's Claude organization through Linked billing on Claude Platform (beta), a request sent as the vendor's operator service account needs three parts:

1. the ID of the user profile that holds the customer's connection, in the `anthropic-user-profile-id` header
2. `billing_policy` in the request body, set to `{"type": "billing_policy", "bill_to": "user_profile"}`
3. the `user-profiles-billing-2026-10-01` beta header

The profile ID decides who pays. If a request names another linked customer's profile, Anthropic bills that customer's organization, and no error reports the mix-up. The generator should check the profile ID on each request against the dealership that asked for the listing.